**One bad file in a multi-file download**

*Hi! I'm new to MCP Apps. My export sends three files together: a CSV, an image, and a `.bat` helper. I figured Claude would skip whatever it dislikes and save the rest, but nothing pops up. What gives?*

Claude doesn't do partial saves here. If it refuses one file in an `app.downloadFile` request, it refuses the whole request. The `.bat` extension is blocked, so the CSV and the image are refused with it. No download dialog appears, and the result has `isError: true`. Remove the blocked file and send the others. The same `isError: true` value also comes back in other cases, such as a user canceling, and the result doesn't tell you which occurred. A missing dialog is your cue to check file types.